**Q: Long agent run, TypeScript SDK tool runner. How do I trigger a summary of the conversation partway through?**

Call `compactBeforeNextTurn()` on the `BetaToolRunner`, the beta helper returned by `anthropic.beta.messages.toolRunner()` in the Anthropic TypeScript SDK. The compaction doesn't happen at the moment of the call. It is scheduled for when the current turn has finished.

```ts
runner.compactBeforeNextTurn();
```

With no argument, the config defaults to `{ type: 'summarize' }`. To pass your own settings, give the method the same config that the `compaction` param of `messages.create()` takes. Note that `toolRunner()` accepts all standard message parameters except `compaction`, so that config can't be supplied as a parameter when the runner is created.